**Q:** A colleague regenerated our Inference hooks signing secret. Is there a grace period for the old one, and is the change logged?

**A:** There is no grace period. Replacing a secret invalidates the previous one immediately.

The change is logged in the Claude Compliance API activity feed (`GET /v1/compliance/activities`) as an `InferenceHooksSigningSecretGenerated` object with the type `inference_hooks_signing_secret_generated`. It records that a request signing secret was generated for the organization's Inference hooks configuration. Its `rotated` boolean separates the two cases: `true` when the generation replaced an existing signing secret, and `false` when it created the organization's first one. Your colleague's action should appear with `rotated` set to `true`.